**Q: Two things on the Research Desk app: where does the scorecards table come from, and am I right that the weekly memo relies on a preview feature?**

You are right about the memo. In the Research Desk workshop app (anthropics/cwc-workshops), the weekly desk memo uses Claude Managed Agents Deployments, which the README labels a research preview. It appears in the console's Deployments tab.

The table is built from session outputs. Each filing analyst writes a file named `scorecard.json` in its session. The app's server downloads those files, validates them and tabulates them into the scorecards table, which comes with CSV. Downloaded scorecards go in the gitignored `outputs/` directory.